A viral post triples traffic to a bedtime-story generator, and with ten days left in the month its organization has spent everything that its Claude API tier allows. The on-call developer wonders whether waiting an hour, or overnight, will bring it back.

It will not. Once an organization reaches its tier's monthly spend cap, the maximum it can spend each calendar month, API usage pauses until 00:00 UTC on the first day of the next month. The restart follows UTC, not the developer's local midnight.

There is a way out before that date. The pause lasts until the new month unless the organization requests a higher limit sooner, and moving to a higher tier restores access. For an app on Start, capped at $500 USD, the next tier is Build, with a $1,000 USD cap.